**Background commands in Claude Code (Ctrl-b)**

Background commands are a feature added in Claude Code 1.0.71. Pressing Ctrl-b runs any Bash command in the background, so Claude can keep working while that command runs. Anthropic's Claude Code changelog describes the feature as "great for dev servers, tailing logs, etc." The same release also introduced the customizable status line.